A homewares retailer in Australia is planning a June sale and wants all of its social posts grouped together in HubSpot under one heading, with tracking tags attached.

That grouping is a HubSpot campaign. The HubSpot staging reference in the canva-creator skill, part of Anthropic's small-business plugin, creates one with this call:

```
POST /marketing/v3/campaigns
{
  "name": "Summer Sale 2026 — Social",
  "startDate": "2026-06-01",
  "endDate":   "2026-06-30",
  "currencyCode": "<Currency from the Business context block, e.g. AUD>",
  "utm": {
    "source": "social",
    "medium": "owned",
    "campaign": "summer-sale-2026"
  }
}
```

The `currencyCode` value comes from the Business context block. The `utm` object carries `source`, `medium` and `campaign`. HubSpot responds with an `id`, which is the campaign ID, a UUID. The reference says to save it, because each social post is associated with the campaign through that value. Campaign staging requires Marketing Hub Professional or higher.